**URL references to remote MCP servers in a Claude plugin**

A Claude plugin references a remote MCP server by its URL. The developer's directory connector, the listing made by submitting that server to the Claude directory, points at the same server. When a user has both the directory connector and the plugin installed, Claude therefore sees one set of tools.